**A clean switch request proves little**

A team verifies its model router by examining the request that moves from Claude Fable 5.1 to an older model, sees no `prefix_binding_mismatch`, and concludes that the history is never edited. The conclusion is unsafe. Blocks that the older model cannot read are dropped before the Claude API checks whether earlier content changed, so an edit can sit there unreported until the conversation returns to Claude Fable 5.1. For preserved thinking, the reliable practice is to scan and measure every turn of a mixed-model conversation.